`"allow"` as the `evaluated_permission` of an `agent.custom_tool_use` event is a go-ahead addressed to your application. In Claude Managed Agents, a custom tool is one that your own code handles, so the value says that the call is yours to run. It does not say that the tool has already executed. After reading `"allow"`, the application runs the tool and sends the output back in a `user.custom_tool_result` event.